**To have fewer subagents running simultaneously, do I shrink the plan the model is allowed to make?**

No, those are separate knobs in Anthropic's Python orchestration mode example for the Claude API:

```python
MAX_CONCURRENT = 10
MAX_TOTAL_SUBTASKS = 2 if DOC_TEST_MODE else 200
```

`MAX_CONCURRENT` limits how many subagents run at the same time, so lower that one. `MAX_TOTAL_SUBTASKS` limits how many subtasks the model may queue in a single call to the Workflow tool, which launches the subagents. It is 200 in a normal run, with the `DOC_TEST_MODE` environment variable unset. Keeping the two apart lets the model plan a large backlog without launching all of it at once. One exception: the PHP port of the example is sequential and ignores `MAX_CONCURRENT`.